**Output price of Claude Haiku 5.5**

Claude Haiku 5.5's output rate is selected by the length of the prompt rather than the length of the response. With a prompt of up to 100,000 tokens, output costs $0.50 per million tokens. With a prompt of over 100,000 tokens, output costs $2.50 per million tokens, which is five times as much.